**Does the `models` array in a Claude rate limit entry hold just one canonical name per model? I'm designing a database column for it.**

Plan for several strings per model. In the Rate Limits API, part of the Admin API, a `model_group` entry describes a set of models whose traffic counts against the same limits. Its `models` field lists every ID and alias that counts against that group. Dated IDs such as `claude-sonnet-4-5-20250929` are included, and so are undated aliases such as `claude-sonnet-4-5`.

Store the list per organization. It covers only the models that the organization has access to, so the array you read in one organization can differ from the one you read in another.